One Claude model in the Microsoft Foundry catalog calls for a check ahead of deployment: review its data retention requirement before you select **Deploy**. The same model cannot be hosted on Azure, as Hosted on Anthropic is its only hosting option, so a team needing Azure hosting has to pick another model. That model is Claude Opus 5.6, listed under the ID `claude-opus-5-6`.